Priya, a backend developer, has loaded tech news articles into MongoDB. For each test question she searches the database in one notebook cell, copies the hits into a prompt, and calls Claude in another cell. She wants one line that does both jobs.

The Claude Cookbook tutorial "How to build a RAG system using Claude and MongoDB" (published March 6, 2024) ends with that line. RAG means answering with context retrieved from a knowledge base. The final Python step sets a query string and passes it, with the MongoDB collection, to the tutorial's own function:

```python
query = "Give me the best tech stock to invest in and tell me why"
response, source_information = handle_user_query(query, collection)
```

Inside that call, `vector_search` retrieves matching articles, and `client.messages.create` sends the query and those articles to `claude-opus-5-5`. The tutorial requires a Claude API key, a VoyageAI API key and a Hugging Face access token.